**Q: I'm working through the npm 12 fix for Claude Code and `npm install -g @anthropic-ai/claude-code@latest` died with `EACCES`. I always put `sudo` in front when that happens. Any reason not to?**

Yes, skip `sudo` here and switch to Claude Code's native installer. When Claude Code updates itself, it runs npm without `sudo`, so its automatic updates would fail with the same permission error you just hit.

The advice covers both commands in the npm 12 fix that can fail with `EACCES`: the Claude Code reinstall you ran, and the earlier step of updating npm from 12.0.x to 12.1 or later with `npm install -g npm@latest`. Install natively, then uninstall the npm package. From that point on, Claude Code's updates don't use npm.